One analyst on Dev's team runs overnight jobs on a remote host through Claude Desktop and asks to be pinged when Claude needs approval, finishes, or hits an API error. Nobody else wants alerts.

Claude Code hooks, commands that the engine on the host runs during an SSH remote session, can be set for a single user. Before the analyst starts the session, Dev adds this `hooks` key to that SSH user's `~/.claude/settings.json` on the host, replacing `/path/to/alert-user.sh` with the alert script's path:

```json
{
  "hooks": {
    "Notification": [
      {
        "matcher": "permission_prompt",
        "hooks": [{ "type": "command", "command": "/path/to/alert-user.sh" }]
      }
    ],
    "Stop": [
      { "hooks": [{ "type": "command", "command": "/path/to/alert-user.sh" }] }
    ],
    "StopFailure": [
      { "hooks": [{ "type": "command", "command": "/path/to/alert-user.sh" }] }
    ]
  }
}
```

To test it, the analyst starts a remote session on the host and sends a message. The script runs when Claude finishes responding.